Adding up daily distinct counts can count the same thing more than once, so Claude API skill analytics avoid that sum wherever double-counting is possible. Over a date range, a field may be recalculated exactly for the window, estimated with a typical error below 2%, or returned as null. Creation-event counts are an exact per-day sum, since their daily values cannot overlap. Addable counters are simply totalled across the days. These rules describe rollup mode, which `starting_date` turns on for the beta `GET /v1/organizations/analytics/skills` endpoint, available on Claude Enterprise with a `read:analytics` key.